**Which stock email phrases is Claude told to avoid when writing as me?**

The inbox-manager skill in Anthropic's Small Business plugin lists lines never to write, because they give away that someone other than the owner wrote the message:

- "I hope this email finds you well"
- "Just circling back"
- "Just following up"
- "Touching base"
- "Per my last email"
- "I wanted to reach out"
- "Please don't hesitate to reach out"
- "At your earliest convenience"
- "As per our discussion"

If your voice profile lists never-dos of your own, those take priority over this list.